Marcus works in a very large repository holding dozens of projects. When Claude Code looks for files by name pattern, the search has felt slow, even when the files he cares about all live in one directory. He wonders whether the way the pattern is written makes any difference.

Since Claude Code 2.1.336, it does. That release improved the speed of Glob, the file pattern search, in large repositories: a pattern that names a folder now searches only that folder. A pattern like this one names the `src` folder:

```
src/**/*.ts
```

With version 2.1.336, Glob looks only inside `src` for it. Marcus gets the speed gain when the pattern includes the folder that holds his TypeScript files, because the rest of the repository is left out of the search.